**Logged the raw response from Claude Fable 5.1. There are `thinking` blocks between the tool calls, but they have no text in them. Bug?**

Those empty blocks are expected under the default settings. `thinking.display` defaults to `"omitted"`, and with that value the progress-update `thinking` blocks, where Claude Fable 5.1 notes what it found and what comes next, are returned empty. An agent that looks mute may in fact be writing updates that your users never receive. Check your client's display setting before you touch the prompt. Setting `display: "updates"` (beta, `thinking-display-updates-2026-08-18` header) fills the blocks in, and `display: "summarized"` returns the updates alongside summarized reasoning.